**Editor's markup: the word "workspace" in a draft wiki page on Claude Tag**

The draft describes the Claude Tag API, a beta for Claude Enterprise organizations that manages Claude Tag in Slack. It uses "workspace" for several different things. My corrections follow.

> "Find your workspace ID in the Claude Console. It starts with `wrkspc_`."

Cut this. A `wrkspc_` ID identifies a Claude Platform workspace and has no connection to this API's Slack workspace IDs. Claude Tag is a claude.ai product, separate from the Claude Console and from Claude Platform organizations, workspaces and API usage.

> "Send `anthropic-workspace-id` to pick the workspace."

Cut this as well. The API ignores that header, so sending it selects nothing.

> "Each Slack workspace has one ID."

It has two. Suggested replacement: "The API issues an ID beginning with `slws_`, shown as `id` on the workspace and as `slack_workspace_id` in bodies and responses. Slack's own ID begins with `T`, or with `E` for an Enterprise Grid, and appears in `slack.workspace_id` and the `slack_workspace_id` query parameter."

> "The team ID is a third identifier."

No. Slack's API uses the word team for a workspace, so the team ID is simply Slack's own workspace ID.

> "Use the API to connect a new workspace."

Readers who try this will find no such operation. A Slack workspace or Enterprise Grid is connected and disconnected in claude.ai.

> "Organization-wide Slack defaults can be scripted."

Change this to say that the organization's Slack defaults are edited in claude.ai, on the **Slack** page in Claude Tag settings.

Please write "Slack workspace" or "Claude Platform workspace" in full wherever the draft now has the bare word.